# Provider review of Manual mode sessions in Claude Desktop on an LLM gateway

When Claude Desktop is deployed on an LLM gateway, the model provider behind the gateway can review Claude's actions for safety. The provider's decision on each action is called a verdict. This is the default check for **Auto mode**, and starting with Claude Desktop 19.28495.1 it also reaches some sessions in **Manual** mode.

## Which Manual mode sessions ask

The tab decides it. A session in the Claude tab in **Manual** mode asks the provider for the review, as an Auto mode session does. Two kinds of session that are easy to overlook belong to this group: the runs of a scheduled task, and a chat where advanced file analysis is on. Code sessions behave differently, because in **Manual** mode they don't ask for a review of shell commands.

## What gets reviewed

For these Claude tab sessions, the review has two subjects: shell commands, and the sub-agents that Claude starts.

## What happens to a shell command

| Result of the review | Outcome in a Claude tab session in Manual mode |
| --- | --- |
| The review flags the command | The command doesn't run, and nobody is asked to approve it |
| No verdict arrives for the command | The command usually runs |

The name **Manual** might suggest that a flagged command goes to the user for a decision, but no such prompt appears. A missing verdict is also not treated as a flag. The word "usually" in the second row matters, since a command without a verdict isn't guaranteed to run, but an administrator shouldn't count on a missing verdict to stop one.